**Alerting someone who has left the tab**

If an agent flow runs asynchronously, Claude's question can sit unanswered because nobody is looking at the browser. An email, a push notification or a Slack message sent at the right moment brings the user back. That moment comes just before the `canUseTool` callback blocks to await a reply, as it does for `AskUserQuestion` in the AskUserQuestion HTML previews demo written in TypeScript. The demo does not include such alerts by default; the Claude Agent SDK feature to add for them is a `PermissionRequest` hook.